Replace one certificate credential and verify the renewal of another: that pair of duties describes certificate upkeep for some Claude Enterprise MCP tunnels. The credential to replace is the certificate authority (CA) generated during setup, whose end date claude.ai lists on the tunnel's page. The renewal to verify belongs to the server certificate, and you read its date from the install itself. These duties apply when the tunnel uses the setup token option.